What does the finished file look like? Kwame, a bookkeeper, wants to know before he promises his client a payroll comparison, since his own attempts ended as one crowded sheet. Claude Academy's payroll-vendor example gives a picture. From three uploaded proposals, Claude produced a spreadsheet with four tabs. Pricing Comparison broke monthly costs down by component, gave an annual total with first-year costs including onboarding, and calculated cost per employee. Features Matrix set what was included against paid add-ons. Contract Terms covered length, cancellation notice, early-termination penalties and price lock guarantees. Integration & Support covered QuickBooks and Slack integration, support hours and whether a dedicated rep was provided. Kwame can upload his client's proposals to Claude and ask for a side-by-side comparison spreadsheet on those topics.